To tell Anthropic from Python code which Google Cloud Storage bucket will hold a workspace's Sealed Safety Data, send the Admin API a label plus the provider type, project number, bucket name and region. This step belongs to customer-owned storage setup in Enterprise Frontier Safeguards, which is in beta. The Anthropic Python SDK call for it is `client.beta.organization.external_storage.create`, and the result exposes `id` and `status.type`.

```python
import anthropic

client = anthropic.Anthropic()

config = {
    "type": "gcp",
    "project_number": "123456789012",
    "bucket_name": "acme-claude-retention",
    "region": "us-east5",
}
storage = client.beta.organization.external_storage.create(
    display_name="Claude retention",
    provider_config=config,
)
print(storage.id, storage.status.type)
```